**Limits on `scope` and `aud_tenant` for `wag` credentials? I'm writing input validation.**

These fields belong to workload authorization grant credentials, a beta feature of Claude Managed Agents.

`scope` is the space-separated list of OAuth scopes to request, such as `tickets:read`. It has two ceilings: 512 characters and 16 values. Scopes that Anthropic reserves aren't allowed in it.

`aud_tenant` is the identifier of your account on the authorization server. It can be up to 256 characters of printable ASCII, and spaces are not permitted. An identifier like `acme-prod` passes, while `acme prod` breaks the rule.

Both fields are optional, and neither can be edited after the credential is created.